Reading, searching, composing and organizing email from Claude on a Mac is possible through a bridge to a macOS email client. That bridge also covers calendar and reminder management and contact search. The email client in question is Airmail, and the Claude marketplace calls the connection Airmail MCP. Its scope is the Airmail app for macOS.